**Four operations on three paths: the Zoom Chatbot API compared**

The partner-built Zoom plugin for Claude includes an inventory of the Zoom Chatbot API in its rest-api skill. The inventory reports 4 endpoint operations but only 3 path templates, meaning URL paths in which braces mark the values to fill in. All four operations sit under one tag, "Chatbot Messages". Setting them side by side shows why the two counts differ.

| Operation ID | Method | Path template | Placeholders |
|---|---|---|---|
| `sendChatbot` | POST | `/im/chat/messages` | none |
| `editChatbotMessage` | PUT | `/im/chat/messages/{message_id}` | `message_id` |
| `deleteAChatbotMessage` | DELETE | `/im/chat/messages/{message_id}` | `message_id` |
| `unfurlingLink` | POST | `/im/chat/users/{userId}/unfurls/{triggerId}` | `userId`, `triggerId` |

Editing and deleting account for the gap. Both address an existing chatbot message through `/im/chat/messages/{message_id}`, so they count as two operations on one template, and the HTTP method tells them apart: PUT edits and DELETE removes.

Sending and link unfurling are related in the opposite way. They have the POST method in common and use different paths. A new chatbot message is posted to `/im/chat/messages`, while the operation summarized as "Link Unfurls" is posted to `/im/chat/users/{userId}/unfurls/{triggerId}`. The unfurl path is the only one under `/im/chat/users/` and the only one with two placeholders.

Spelling varies between entries. The message placeholder is written with an underscore as `message_id`, whereas `userId` and `triggerId` are in camel case. The delete operation's ID contains an "A" (`deleteAChatbotMessage`) that `editChatbotMessage` lacks.